An event-planning company's developer drafts a launch email for the new venue-availability tool: "Open Claude and it's already connected." The tool server lives on the company network, and staff will reach it through a private link.

The email promises something that this setup can't deliver. The link is an MCP tunnel in Claude Enterprise, and auto-connect with Enterprise Managed Auth doesn't work through a tunnel. For an MCP server reached this way, every member completes an OAuth sign-in to the server personally.

A correct launch email tells each planner to sign in to the venue-availability server, and the rollout should leave time for that step. If the OAuth authorization server has a route on the tunnel, the developer also counts that route toward the tunnel's maximum of 100 routes.